**An old enough model can still fail a prefilled request**

Being a Claude 4.5 or earlier model isn't sufficient for a Messages API request that ends in a developer-written `assistant` message, known as a prefill, to go through. The model must also still be served on the platform you use. Claude Sonnet 4.5 no longer is on Anthropic-operated platforms, and Claude Opus 4.5 is deprecated there. A partner-operated platform may follow different dates, since partners set their own schedules. The status to check is retirement, because all requests to a retired model fail.